# How to fall back to a session without async tools

Sometimes a workload on Claude Managed Agents (beta, header `managed-agents-2026-04-01`) has to carry on without async tools. The steps depend on when the refusal happens.

## Refused at creation

Session creation has three async tools errors, each with status 400. Two carry the code `async_tools_unsupported`: an unsupported model, and async tools not being available for the session. Retry these without async tools. The third error, `async_tools` set to `null`, is the one that a careless retry causes, so build the new request in one of the two accepted ways. Omit the field, or send this value:

```json
{"async_tools": {"type": "disabled"}}
```

Either way, the response has `{"type": "disabled"}`. Clearing the field to `"async_tools": null` fails.

Leave other sessions alone at this point. If Anthropic stops offering async tools for new sessions, sessions that already have them keep them.

## Refused while the session runs

The Messages API can refuse async tools for a thread's model or for your organization. The refusal shows up on the stream as `model_request_failed_error`.

1. Interrupt the agent to end its open scripts. Many errors stop the agent and leave its scripts open, and a session that stays `running` after a `session.error` event is expected while scripts are open.
2. Create a new session without async tools, using either request form above.
3. Alternatively, when the model is the cause, create the new session with a supported model. This option doesn't apply when the refusal concerns the organization.